**How a lead agent and its helpers exchange work**

A helper does not have to mail in its conclusion, because its final answer reaches the lead on its own once the helper is done. Communication during a run passes through a hub held in memory, which additionally tracks how many tool calls each agent made and stores the log. The Claude Cookbook's Python recipe "Multi-agent teams under latency pressure and budgets" borrows this design from the Async multi-agent orchestration cookbook. It exposes the design as client-side tools: `create_subagents` for the lead, plus `send_message` and `wait_for_message` for all agents.